**Q: Am I right that a state supplement from the employment-legal `policy-drafting` skill is just the differences, not a full second copy of the policy?**

Yes. The skill, from Anthropic's claude-for-legal repository, calls for a supplement for each jurisdiction where the rule differs from the core policy, the single text that applies everywhere. Supplements are to stay tight, contain only what is different and not repeat the core. Each one states what employees working in that state are subject to in addition to, or instead of, the core policy, and cites the state law if that is helpful. The format is:

```markdown
### [State] Supplement

Employees working in [State] are subject to the following in addition to / instead of the core policy:

- [Specific difference]
- [Cite the state law if helpful]
```